**An instruction that didn't carry over to the next thread**

Priya runs weekly sales reporting for a regional distributor. Midway through a long Slack thread she told Claude she likes her numbers in tables. On Monday she started a new thread and got paragraphs again, so she now pastes the same reminder into every request.

Claude Tag, which is Claude working in Slack, has channel memory for this: instructions it saves for later threads in a channel. Claude decides what is worth saving, so a passing remark may not have been kept. Priya should make the request explicit:

```
remember for this channel: always post reports as a table
```

She then verifies what stuck by asking Claude what it remembers about the channel. If the table rule appears in its answer, she can stop pasting the reminder.